**Event-driven video subscription in the Zoom plugin's `video-sdk/windows` skill**

The `video-sdk/windows` skill, part of the Zoom plugin in the anthropics/knowledge-work-plugins GitHub repository, teaches an event-driven video subscription pattern for the Zoom Video SDK for Windows, a C++ library. In this pattern an application class derives from `IZoomVideoSDKDelegate`, the interface through which the SDK delivers callbacks. It overrides five callbacks and subscribes to or unsubscribes from users' video canvases inside them.

```cpp
class MainFrame : public IZoomVideoSDKDelegate {
public:
    void onSessionJoin() override;
    void onUserJoin(IZoomVideoSDKUserHelper*,
                    IVideoSDKVector<IZoomVideoSDKUser*>* userList) override;
    void onUserVideoStatusChanged(IZoomVideoSDKVideoHelper*,
                                  IVideoSDKVector<IZoomVideoSDKUser*>* userList) override;
    void onUserLeave(IZoomVideoSDKUserHelper*,
                    IVideoSDKVector<IZoomVideoSDKUser*>* userList) override;
    void onSessionLeave() override;
};
```